An orchestra's web team produces program notes with bulk Claude jobs and tracks them in a hand-edited text file of job IDs. Several entries are missing, and the file says nothing about which jobs are done.

The Message Batches API can report this directly. A Message Batch is a group of Messages API requests processed asynchronously, and `client.messages.batches.list()` in the Anthropic Python SDK enumerates them:

```python
import anthropic

client = anthropic.Anthropic()

for batch in client.messages.batches.list(limit=20):
    print(batch.id, batch.processing_status)
```

Each line shows a batch's ID beside its processing status. Although the call passes `limit=20`, the loop doesn't stop at twenty batches. Iterating the returned object auto-paginates, which means the SDK continues through all pages until the full set has been printed. The team can drop the text file and run this script when someone asks about a job.